Two hours of silence from Anthropic coincided with a key problem at a veterinary appointment-booking app. With the key fixed, the developer prepares to switch the alert receivers back on and wait for the backlog.

There is nothing to switch on, and no backlog will arrive. Organization webhook endpoints (a Claude API beta) that depend on the default workspace's customer-managed encryption key stay enabled while Anthropic can't use that key, and deliveries resume once it can. Events that couldn't be delivered in between are dropped and never sent later, and Anthropic doesn't announce the drops.

The developer catches up by hand instead: confirm that each endpoint's `state` is `enabled`, then check the resources behind the subscribed events. For encryption key events, that means listing the keys and validating each one. For customer-owned storage events, it means listing the buckets and checking `status.healthy` and `status.last_checked_at`.